# Troubleshooting the Claude Agent SDK Simple Chat App demo

These entries apply to the Simple Chat App (`simple-chatapp`), a Node.js demo in the anthropics/claude-agent-sdk-demos repository that uses the Claude Agent SDK.

**"I opened http://localhost:3001 to chat. Is that the right address?"**
No. Port 3001 is where the backend runs, an Express server with WebSocket. The address meant for your browser is http://localhost:5173, where the Vite + React frontend is served. Both come up when the app starts, so switch to port 5173.

**"All my chats vanished when the server restarted."**
This is how the demo works. Chats are held by `ChatStore`, which lives in memory, and every chat is lost on a server restart. The fix for production use is to replace `ChatStore` with a database.

**"I moved chats into a database. Will Agent Sessions now survive a restart?"**
Not from that change alone. The Claude Agent SDK maintains its own internal state for multi-turn conversations, meaning conversations with several back-and-forth exchanges. For Agent Sessions to persist across server restarts, you need to save the SDK's conversation transcripts and restore them, and that internal state must be kept in sync with your storage. This work is called transcript syncing.

When something disappears after a restart, ask which of two things was lost: the app's chats, which call for a database in place of `ChatStore`, or the Agent Session, which calls for persisted and restored transcripts.